The astronomy club's stargazing-tips bot is maintained by whoever volunteers that semester. This term's volunteer wiped her desktop, reinstalled her code editor, and now gets "command not found" when she types the Google sign-in step from the handover notes.

The missing piece is the gcloud CLI, Google Cloud's command-line tool. Local development against Claude Models on Google Cloud (Google managed), the Claude offering that Google operates in Agent Platform, requires it to be installed. Google's install page is https://cloud.google.com/sdk/docs/install.

The credential commands for both calling methods come from that tool. With the Anthropic SDK, which uses Application Default Credentials, she might need to run `gcloud auth application-default login`. With cURL, she can get a token from `gcloud auth print-access-token`, after first running `gcloud auth login` or `gcloud init`.